The `--settings` flag passes a settings file to Claude Code, and version 2.1.323 (November 12, 2026) changed what happens when that file is malformed. Start-up was changed to stop when two conditions are both true: the file isn't valid JSON, and it has a `sandbox` key. The stop occurs even when that key is one that turns the sandbox off.